Dmitri builds an inventory helper for a bicycle shop. For stock questions he wants a lookup to happen every time, and for the closing summary he wants no lookups at all. So far he has been writing "please check first" into the prompt.

Model Context Protocol (MCP) sampling requests have a dedicated control: the `ToolChoice` interface, whose optional `mode` field governs tool selection.

- `"auto"` is the default and leaves the decision about tools to the model.
- `"required"` means the model MUST use at least one tool before completing.
- `"none"` means the model MUST NOT use any tools.

For stock questions, Dmitri's `ToolChoice` value is:

```json
{ "mode": "required" }
```

For the summary he switches to `"none"`. `ToolChoice` is deprecated as of protocol version 2026-07-28 (SEP-2577) but stays in the specification for at least twelve months.